**Q: Which protocol revision and transport does my MCP server need to serve skills to Claude? And do I drop support for the older revisions?**

Serve MCP revision 2026-07-28. The transport is Streamable HTTP, or stdio if you're serving Claude Code.

Don't drop the older revisions. Your server should keep answering `initialize` for the earlier revisions that it already serves, alongside the new one. The Skills extension itself is declared in the `server/discover` response, with `"2026-07-28"` in `supportedVersions`.

To confirm the revision in Claude Code, enter `/mcp`, select your server, and look for **Protocol** 2026-07-28 and **View skills**. After a connector starts to serve revision 2026-07-28, its skills can take a day to show.